What the Claude API calls interleaved thinking is reasoning that continues inside a tool-use loop. With thinking on, a model such as Claude Opus 5.6 may think before it makes its first tool call. Interleaved thinking extends that to the gaps between calls: when a tool result comes back, the model can reason about it and then choose its next step. Adaptive thinking (`thinking: {"type": "adaptive"}`) provides this automatically, while legacy manual extended thinking needs the `interleaved-thinking-2025-05-14` beta header on a model that supports it.